When an organization changes an on/off setting such as chat sharing, project sharing, email updates, a Claude Security permission, an Artifact type, browser data import or Claude Science auto mode, the Claude Compliance API describes the change with three fields. `previous_value` and `current_value` can each be true, false or null, and both are optional. The optional `type` string identifies the setting. These entries sit in the `updates` array of a `ClaudeOrganizationSettingsUpdated` activity, which `GET /v1/compliance/activities` returns, so code that parses them should handle null and missing values.